An organization that shares Claude Code data through the Development Partner Program loses that sharing everywhere, in all its workspaces, after a change made in just one of them. The change is enabling Enterprise Frontier Safeguards (EFS) on Claude Platform. EFS disables Anthropic Human Review, in which an Anthropic team examines safety monitoring findings, and disabling that review is what stops the sharing organization-wide.